**`ContentTooLargeException` and four other 4xx classes**

`ContentTooLargeException` is thrown by the Claude API Java and PHP SDKs for status 413, which the API returns when a request exceeds its size limit. Those two SDKs also share `BadRequestException` (400), `NotFoundException` (404), `ConflictException` (409) and `UnprocessableEntityException` (422). The Ruby SDK uses the same stems ending in `Error`: `ContentTooLargeError`, `BadRequestError`, `NotFoundError`, `ConflictError` and `UnprocessableEntityError`.

```php
try {
    // Claude API call
} catch (\Anthropic\Core\Exceptions\ContentTooLargeException $e) {
    // 413
} catch (\Anthropic\Core\Exceptions\NotFoundException $e) {
    // 404
}
```